An investor relations assistant tracks a group of peer companies: their results, payouts, headlines and analyst views. He wants to confirm that a data connection for Claude has functions for company matters and isn't limited to prices.

Among its 24 tools, the Twelve Data connector for Claude includes ten for companies and corporate events. A tool is a named function that the connector makes available. They are:

```
get_company_info
get_company_news
get_financials
get_statistics
get_analyst_data
get_earnings
get_dividends
get_splits
get_ipo_calendar
get_regulatory_data
```

These sit alongside the connector's stated abilities to access company fundamentals, such as income statements and analyst ratings, and to monitor earnings calendars, IPO calendars, dividends and splits. The assistant can ask about a peer company in plain English, and the connector selects the right endpoint and builds the parameters for him.